**Q: Can someone give me the overall setup sequence for Claude Models on Google Cloud (Anthropic managed)? Also, do I start from scratch for a second project?**

Account setup runs in four steps, in this order:

1. Subscribe to the listing in Google Cloud Marketplace.
2. Enable the services on the project (`claude.googleapis.com` and `anthropic-managed-claude.cloudpartnerservices.goog`).
3. Set up your Anthropic organization.
4. Open the Claude Console.

A second project doesn't begin at the top. Skip the Marketplace subscription and pick up at step 2 inside the additional project: enable the two services there, then continue with the organization setup and opening the Claude Console.